A retention or data-handling setting that has not yet been evaluated can block a Compliance API request for local sessions, meaning sessions run on users' machines. Load plays no part: the condition depends on the data and settings of the organization that ran the session, and it can persist for an extended period. The resulting 503 mentions `retention overrides`. Expect the phrase `for this page` when listing sessions, and `for this session` when retrieving a session or reading its messages.